**Do I need to match on every event type just to get the words?**

*I expected to write a big `match` over all the kinds of streaming events the Claude API sends and dig the text out of the right arm. Is there less boilerplate in Rust?*

There is. Events in the Claude API Rust SDK have a `text_delta()` helper, where a text delta is one incremental piece of the reply's text. Pair it with `if let`:

```rust
while let Some(event) = stream.try_next().await? {
    if let Some(text) = event.text_delta() {
        print!("{text}");
    }
}
```

The inner block executes only when the event carries a text delta. Every other event falls through untouched, and the loop moves on to the next one.